An inventory assistant for an antiques auction house catalogues lots all day in a single conversation. Worried that the conversation will outgrow what the model can hold, the developer sketches code to summarize old turns and restart the job every hour.

Claude Managed Agents handles this inside the session, the stateful interaction with the agent. Context compaction is built in: when the session approaches the maximum context, the API automatically condenses the session history so that the interaction keeps going. The hourly restart isn't needed for that purpose.

A second built-in feature addresses the developer's other concern, the expense of carrying so much history. Prompt caching caches repeated historical tokens, which reduces both processing time and cost. The price of a cache read differs by model, so no single figure describes the saving, but the session's cumulative spend at public list rates is visible in `usage.list_cost`.